**GCS Case bucket: what exactly do I poll?**

*First time on Google Cloud Storage. Our Case bucket came from the Claude Console's Terraform file. Which paths, which method?*

Start every path with your Anthropic organization ID. In a bucket set up with that Terraform file for Enterprise Frontier Safeguards (beta), everything lives inside a folder with that name, so the two locations to watch are:

```
<organization ID>/review-cases/
<organization ID>/review-notices/
```

The first holds Safety Cases, Anthropic's requests to investigate a set of messages. The second holds the Safety Notices that Anthropic writes as files. List both on a schedule with the `Objects: list` method of the Cloud Storage JSON API, and send an alert for each new object. Bare prefixes such as `review-cases/` are the Amazon S3 layout.